**Half our traffic goes to the Claude API directly and half to Claude Models on Google Cloud (Anthropic managed). Do memory store calls need a different beta header on each?**

No, those two match. Memory stores, the beta Claude Managed Agents feature that gives an agent memory across sessions, require `agent-memory-2026-07-22` on three platforms: the Claude API, Claude Platform on AWS, and Claude Models on Google Cloud (Anthropic managed). On all three, leave `managed-agents-2026-04-01` off the memory store call, because sending both headers returns a 400 error.

Amazon Bedrock is where `agent-memory-2026-07-22` is not used; memory store requests there take `managed-agents-2026-04-01`. Note also that session endpoints, including the call that attaches a memory store to a session, use `managed-agents-2026-04-01`.